Good news and bad news get separate places in a product metrics review. Missed targets, negative trends, early warnings and metrics the team cannot see or understand well go under the heading Areas of Concern. Beaten targets, positive trends worth sustaining and strongly performing segments or features go under Bright Spots. Both headings are defined by metrics-review, a skill in the Product Management plugin of Anthropic's anthropics/knowledge-work-plugins repository.